A website-testing agent clicks through a checkout flow one action at a time: click, read the result, click again, dozens of times in one turn. After such runs the next request is billed as if nothing were cached, and no error appears.

The Claude API's lookback window is responsible. Each prompt cache breakpoint, a block marked with `cache_control`, searches back at most 20 positions for a prior entry. Consecutive `tool_use` blocks count as one position, as do consecutive `tool_result` blocks, but a sequential loop alternates between them and keeps adding positions. Many text or image blocks have the same effect. Past 20, the next request's breakpoint can't find the previous entry and misses silently.

Either place an intermediate breakpoint every ~15 positions in long turns, or put the marker within 20 positions of the previous turn's last cached block. The marker on the chosen block is:

```json
"cache_control": {"type": "ephemeral"}
```